A job offer's title, numbers, and start date should read the same in the candidate email, the filled offer, and the deck shown on the call. Claude Cowork users get that agreement when all three are written at once. The way to arrange it is to list the related outputs in one prompt.